The secure methods that an iPhone owner already uses with any other app, namely the device's built-in sharing system and its permission system, are also what link Claude to apps like Messages, Mail, Calendar and Reminders. Handing a drafted text to Messages goes through sharing, and checking a schedule goes through a calendar permission. Claude for iOS builds its connection to the device's apps on these standard iOS mechanisms, and the integration is supported on every Claude plan.